**Programs that a plugin hook needs on an SSH remote machine**

A hook's command can call other programs, with `jq` and `python3` as two examples. In a Claude Desktop SSH session, the place to install them is the remote machine. Suppose a plugin's hook calls `jq`: you would add `jq` to the SSH host. Installing the called programs there is the remedy when Desktop reports `A hook of the "<plugin>" plugin gave no usable answer`, where `<plugin>` is the name of the plugin that owns the hook.